# Troubleshooting: an `events/stream` connection drops during quiet periods

**Applies to:** push delivery in the MCP Events extension as accepted in SEP-3415 (created 2026-10-05, Final). The current MCP specification takes precedence over the SEP.

**Symptom.** A long-lived `events/stream` request works while events flow, then closes or goes silent when nothing is happening upstream.

**Check the client's request timeout.** Clients SHOULD NOT apply their default timeout to `events/stream`. The heartbeat, a periodic keepalive notification from the server, is the liveness signal instead.

**Check intermediaries.** Load balancers and egress proxies commonly close idle connections after 60 to 100 seconds. Each side SHOULD keep the heartbeat interval below the idle timeouts that it knows about.

**Check the granted interval.** A client MAY put `heartbeatMs` in the request params, but that is a suggestion. The server honors it within its own bounds and clamps it otherwise. The authoritative number is the `heartbeatMs` in each `notifications/events/active` message. With no suggestion the server picks the value, and 30 seconds is the recommended default. A heartbeat goes out whenever the interval passes with no other message on the stream.

**Decide when the stream is dead.** A client that has received nothing for three times the granted interval, counted from `notifications/events/active`, SHOULD treat the stream as dead. With a 30-second grant that is 90 seconds. On stdio, end of file on stdout reveals a dead server, so the heartbeat only advances the cursor there and the server MAY grant a longer interval.

**Recover.** Send a new `events/stream` with the same subscription and the last known cursor, the opaque position marker from earlier messages. Clients SHOULD wait a random jitter first, so that a server restart does not bring them all back at once.